**Decision guide: how to give Claude context in the Claude Code VS Code extension**

Start with what Claude already has. By default, the extension lets Claude see which file is open and whatever text you have selected. For anything beyond that, pick the method that matches the material. The prompt box mentioned below is the input area at the bottom of the chat panel.

| What Claude needs | What to do |
| :- | :- |
| A file or folder whose name you roughly know | Type `@` plus part of the name in the prompt box and select a match |
| A file or folder you can see in VS Code's Explorer | Right-click it and select **Claude Code: Add to Chat** |
| A particular range of lines | Select the lines in the editor and press `Option+K` (Mac) or `Alt+K` (Windows/Linux) |
| Output from a terminal | Type `@terminal:` and then the terminal's title |
| An image you have copied | Paste it into the prompt box |
| A file as an attachment | Click **+** in the prompt box and select **Attach file** |

Three of these rows need more detail.

The `@` match needs only part of a name. Typing `@auth` matches both `auth.js` and `AuthService.ts`, and you select the one you mean.

The line shortcut inserts a reference into your prompt that names the file and the range. Selecting lines 5 through 10 of `app.ts` produces this:

```
@app.ts#5-10
```

The terminal reference uses underscores where the title has spaces. A terminal titled "build log" is written like this:

```
@terminal:build_log
```